**Headers of Get Deployment (Managed Agents beta)**

Get Deployment, the Claude API endpoint `GET /v1/deployments/{deployment_id}` that retrieves a configured agent instance, lists three headers, and all three are optional. `anthropic-version` is a string, `anthropic-beta` is an array of AnthropicBeta values, and `anthropic-workspace-id` is a string. Anthropic's curl examples for the endpoint set the first two as follows:

```
anthropic-version: 2026-10-21
anthropic-beta: managed-agents-2026-04-01
```